**Retrying after a link attempt is refused**

Suppose a person clicks **Cancel** on an approval screen while linking their Claude organization to an app through Claude Platform OAuth linked billing, a beta feature. The app can let them retry by sending them to approve with a fresh pushed authorization request. It learns of the failure from the callback on its redirect URI, which carries its own `state` value along with the error parameter `error=access_denied`.